Cowork is split across both session families of Anthropic's Compliance API. When a user runs it on their machine while signed in with a Claude Enterprise account, the result is a local session, returned by the local session endpoints. When it runs in the cloud, the result is a remote session. The remote family also holds Claude Tag sessions started in Slack and sessions in the new projects experience, both covered in beta.